# Questions before a first async tools project

These answers apply to Claude Managed Agents (beta, header `managed-agents-2026-04-01`) and the Python SDK. Async tools let a client run a custom tool in the background while it goes on messaging the agent.

**What has to be in place first?** Three things: the latest version of the SDK, a credential that the SDK can find (a CLI sign-in is one), and an agent environment.

**Is there an async setting on the tool?** No. The custom tool's definition stays as it is. Async tools are turned on later, when the session is created.

**What does the agent definition look like, then?** It is an ordinary one. This call creates an agent on `claude-opus-5-6` with a single custom tool:

```python
from anthropic import Anthropic

client = Anthropic()

agent = client.beta.agents.create(
    name="Release Agent",
    model="claude-opus-5-6",
    tools=[
        {
            "type": "custom",
            "name": "deploy",
            "description": "Deploy a Git branch to staging",
            "input_schema": {
                "type": "object",
                "properties": {
                    "branch": {"type": "string", "description": "Branch name"},
                },
                "required": ["branch"],
            },
        },
    ],
)
print(agent.id)
```

**I have two IDs saved. Which is which?** The prefix tells them apart. The value printed above is the agent's ID and begins with `agent_`. A session's ID begins with `sesn_`, and that is the one the client uses to send events and to read the stream.

**Can my client start `deploy` the moment the agent calls it?** A client that starts a tool as soon as its `agent.custom_tool_use` event arrives, with no check of the call's permission outcome, should be used only with tools on `always_allow`. A custom tool created through the API, such as `deploy` here, has `always_allow` by default.